Budgets and time rarely stretch to every possible way of making a Claude API application faster. Say a developer timed caching and a shorter prompt but never measured a different model or effort setting, although those bear on the choice. The write-up should say plainly that model and effort are untested, so the reader knows where the evidence stops. Leaving that statement out is the failure mode called "hiding what wasn't tried".